Behavox, a compliance and security company, was an early customer of Claude for Enterprise bundled with Claude Code, Anthropic's coding agent. In Anthropic's August 20, 2025 announcement, Artem Pikulin, Behavox's Senior Manager of Machine Learning Operations, said: "Since bundling Claude for Enterprise with Claude Code, we've rolled it out to hundreds of developers, and it has quickly become our go-to pair programmer." He added that its coding assistance consistently outperformed other agents.